AUTONOMAD's Claude marketplace listing makes two claims about what happens when a user books through the single link that Claude provides: the booking is confirmed in seconds, and it is saved to Apple Wallet. That link covers the flights, hotels and tours the user picked, booked together with one payment. AUTONOMAD is a travel plugin for Claude.